The founder of a small tutoring app watches her monthly Claude bill climb and assumes that any saving will make the answers worse. Anthropic's article "Reducing cost and improving performance with Claude Platform", written by Lance Martin and published on September 8, 2026, disputes that assumption. Anthropic says it has found that many applications on Claude Platform can cut costs without giving up performance, using three fixes. The first is to maximize the prompt cache hit rate, so that already processed input is read back instead of recomputed. The second is to remove anti-patterns from prompts when upgrading to frontier Claude models. The third is to calibrate effort, the setting for how hard Claude works, to the task. Anthropic put this guidance into the claude-api skill, and she can use that skill in Claude Code to look for savings in her own app.